**`key`: three forms of `text`, and how `type` differs**

`key` presses keys in the Claude API's browser use tool, `browser_toolset_20260801`. Its `text` can name one key (`"Enter"`), a chord joined by `+` (`"ctrl+a"`), or a sequence separated by spaces (`"Backspace Backspace"`). The optional `repeat` runs from 1 to 100 and defaults to 1:

```json
{ "text": "Backspace", "repeat": 5 }
```

`type` also has a `text` parameter, but treats it as a literal string and types it at the current focus. Your application's executor performs both and should validate `repeat`, since the API doesn't enforce the range.